Lift wait times at a ski resort live in the resort's own database. The developer of its trip-planning agent has a function that looks them up, but the answer stays in her Node process and never reaches the agent that asked for it.

Claude Managed Agents calls such a function a custom tool: the agent requests it, and her code runs it. The output returns to the session as a `user.custom_tool_result` event. In the TypeScript SDK she sends it with `client.beta.sessions.events.send`, which takes the session ID and an `events` array:

```typescript
await client.beta.sessions.events.send(session.id, {
  events: [
    {
      type: "user.custom_tool_result",
      custom_tool_use_id: "sevt_abc123",
      content: [{ type: "text", text: "Summit lift: 12 minute wait." }],
    },
  ],
});
```

The value of `custom_tool_use_id` identifies the call she is answering, and `content` holds the tool's output.